**Q: Need a stateful agent run on Claude without hosting the sandbox myself. Endpoint? GA or beta?**

Beta. The Claude API's Sessions API runs stateful agent sessions in managed cloud sandboxes, so it fits what you describe. Its endpoints are:

```
POST /v1/sessions
GET /v1/sessions/{id}/events/stream
```

Both live under `https://api.anthropic.com`. Two neighboring APIs are also in beta: the Agents API, which defines reusable, versioned agent configurations for Claude Managed Agents, and the Environments API, which configures sandbox templates for agent sessions. Access to beta features of the Claude API goes through beta headers.